`client.Beta.Organization.Workspaces.RateLimits.List` is a beta method of the Anthropic Go SDK that lists the rate limits of one workspace. The workspace ID is its positional string argument, and `anthropic.BetaOrganizationWorkspaceRateLimitListParams` follows it. The method calls GET /v1/organizations/workspaces/{workspace_id}/rate_limits. Its result uses the `PageCursor` pagination type, in full `*pagination.PageCursor[anthropic.BetaWorkspaceRateLimit]`, together with an `error`.

```go
client.Beta.Organization.Workspaces.RateLimits.List(ctx context.Context, workspaceID string, query anthropic.BetaOrganizationWorkspaceRateLimitListParams) (*pagination.PageCursor[anthropic.BetaWorkspaceRateLimit], error)
```